**Git 2.29 for partial clones on Claude Code self-hosted runners**

Git 2.29 is the minimum version that lets git reads download a partial clone's missing objects in certain Claude Code sessions. The sessions affected are self-hosted runner sessions that lack workspace trust, for example those started with `--trust-workspace false`. The requirement was introduced on January 5, 2027, in Claude Code version 2.1.359.